`environment_id` must hold the pool's `ccpool_` ID whenever a Claude Tag channel or workspace stores a restricted runner pool and Terraform manages it. To get the value, read `settings.environment_id` from the matching data source, either `anthropic_beta_claude_tag_slack_channel` or `anthropic_beta_claude_tag_slack_workspace`. An apply that would change or clear the ID fails with `runner_pool_restricted`. The Claude Tag API is in beta and serves Claude Enterprise organizations only.